Reviewing code before a deploy, a security engineer asks what stops someone from typing a guessed identifier into a URL and reading another conversation. In the assistant-ui quickstart for Claude Managed Agents (Anthropic's claude-quickstarts repository), the session id arrives from the browser and becomes an API path parameter, while the server key can see the whole workspace.

So every route under `/api/sessions/[id]` first passes the id through `ownedSession()` in `lib/owned-session.ts`. The id must parse, resolve, belong to this quickstart's agent, carry the quickstart's metadata tag, and not be archived. Files never exist outside a session either: uploads post to `/api/sessions/[id]/files`, and downloads check the file id against that session's own file set before a byte moves. This gate is what keeps a guessed id from reading the workspace.